**Q: I administer Claude Code for a company on a cloud provider. I thought `modelOverrides` was a Bedrock-only feature. Does it help us on Microsoft Foundry?**

It does. Claude Code's `modelOverrides` setting, which maps Anthropic model IDs to provider-specific model IDs, is used by administrators on three platforms: Amazon Bedrock, Google Cloud's Agent Platform and Microsoft Foundry. A Bedrock inference profile ARN is only one example of a mapped value.

The purpose is to route each model version to a specific inference profile, version name or deployment. Administrators do that for governance, for cost allocation, or for regional routing. Add one entry per model version you want to route, with the Anthropic model ID as the key and the provider's ID as the value.